Two things are needed to link Claude to a company's field service knowledge workspace: a workspace name and a company-provided account. The name can be read from the first part of the platform's web address, and the account is used to sign in after the name is entered. These are the connection steps for the Motherboard connector, and a Motherboard account issued by one's company is a requirement.